**Q: I'm new to Fastly and keep seeing "Falco" in the description of the Fastly Agent Toolkit. What does that tool actually do?**

Falco is a tool for working on VCL code, and it does four jobs: linting, testing, simulation and formatting. The Fastly Agent Toolkit, which Fastly publishes in the Claude plugin marketplace, devotes one of its six skills to Falco, so a coding agent has reference documentation on the tool to consult. Fastly's listing names Falco in one of its example prompts: "Transpile my XVCL files to VCL and test them with Falco". In that prompt, XVCL files are first converted to VCL, and Falco then tests the resulting VCL.